**Which HIPAA setup rules out Claude Tag in a Claude organization, and is there any way around it?**

Claude Tag isn't available in a Claude organization that has Anthropic's HIPAA configuration applied to Claude Code and Cowork in local mode.

The route forward is a second organization. Ask your Anthropic account team about a separate Claude organization, without that configuration, to hold the Slack pairing, which links your Slack workspace to a Claude organization. A separate organization doesn't change the data rules. Claude Tag is not a HIPAA-eligible service under Anthropic's Business Associate Agreement, so protected health information must still not be submitted to it.